**Annotated command: the vault check that precedes Claude CMEK setup on Azure**

One Azure CLI or Cloud Shell command tells you whether an Azure Key Vault can hold a customer-managed encryption key (CMEK) for Claude Platform or Claude Enterprise. Run it ahead of creating the key.

```bash
az keyvault show --name <your-vault-name> \
  --query "{sku:properties.sku.name, rbac:properties.enableRbacAuthorization, purge:properties.enablePurgeProtection, pub:properties.publicNetworkAccess, net:properties.networkAcls.defaultAction, ipRules:properties.networkAcls.ipRules, uri:properties.vaultUri, tenantId:properties.tenantId}"
```

The query gives each vault property a short name.

- **`sku`** decides the key types on offer. `"premium"` is required for the hardware-protected 256-bit AES key (`oct-HSM`) that Anthropic strongly recommends for new keys, and for `RSA-HSM`. A `"standard"` vault supports only software-protected `RSA`. Either RSA type must be 3072 bits or larger.
- **`rbac`** reports `enableRbacAuthorization` and must read `true`.
- **`purge`** reports `enablePurgeProtection` and must read `true`. On `false` or `null`, turn purge protection on first. Once on, it can't be turned off.
- **`pub`** reports `publicNetworkAccess` and must read `"Enabled"`, because private endpoints aren't supported.
- **`net`** and **`ipRules`** are read together. `"Allow"` passes. `"Deny"` passes when `ipRules` contains Anthropic's outbound IP addresses, and it also means that you run the `az keyvault key` commands from an address the vault allows.
- **`uri`** (`vaultUri`) and **`tenantId`** are values to copy. Whoever adds the key in Claude needs both, along with the key name.

Region is absent from this query. For the lowest latency, use a vault in `northcentralus` or `eastus2`.